**Delete a Memory Store with curl (Claude API, beta)**

The Claude API's beta Delete a Memory Store endpoint can be called with curl against `api.anthropic.com`. `$MEMORY_STORE_ID` holds the store's `memstore_...` ID, and `$ANTHROPIC_API_KEY` is sent as a bearer token. Running the command removes the store with all its memories and memory versions, and it can't be undone.

```bash
curl https://api.anthropic.com/v1/memory_stores/$MEMORY_STORE_ID \
    -X DELETE \
    -H 'anthropic-version: 2026-10-21' \
    -H 'anthropic-beta: agent-memory-2026-07-22' \
    -H "Authorization: Bearer $ANTHROPIC_API_KEY"
```